A repository holding a Claude app's eval stays lean when it tracks what is needed for a rerun and ignores output that is derived or bulky. The tracked side is the runner, the inputs, the grader and `.claude/hillclimb/<flow>/` without its `traces/` transcripts. The ignored side is four `.gitignore` patterns: `**/traces/`, `report.html`, `state.json` and `trajectory/`. In `/claude-api build-eval` this arrangement is the option labelled "Commit the eval (Recommended)", and it is presented with the actual count in the form "N files, ~X MB".